**Optional helpers checked by `preflight`**

`preflight` checks four optional helpers for the Code Modernization plugin. `scc` or `cloc` supplies size metrics. Python 3.8 or newer, as `python3` (`python` or `py -3` on Windows), serves the map, the shard builder, the proof and the report. A build toolchain for the stack enables the strongest proof, which runs old and new side by side. The whole system in the tree, including deployment descriptors, copybooks and DDL, is needed for entry points and data lineage. Without a toolchain, the plugin falls back to recorded-output tests and says so.